**Nesting Claude Code's spans inside an application's trace**

An application that launches Claude Code as a subprocess can have its spans (tracing is in beta) appear within the application's own distributed trace, with `claude_code.interaction` under the caller's span. This works for Agent SDK sessions and for non-interactive `claude -p` runs. It doesn't work for interactive sessions, which disregard an inherited trace parent so that a stray CI or container value isn't picked up by accident. The application passes its W3C context through `TRACEPARENT` and `TRACESTATE`, read as each interaction span starts.